**An entry we don't recognize turned up in our Claude IP allowlist. Can we review past edits somewhere?**

Yes, provided the Compliance API is set up for your organization. Its Activity Feed records changes to the IP allowlist (a beta feature that limits covered requests to the IP ranges you list), so you can audit them there.

This record is especially useful if you selected the checkbox that lets admins (owners in claude.ai) open the allowlist settings page from any IP address. That option keeps a way back in after a lockout, but someone who compromises an admin's or owner's session could edit the list remotely. The Activity Feed gives you a way to review those edits.